**Where to learn when Claude Code subagents help**

Deciding when a subagent helps most, and spotting the common anti-patterns to avoid, is one skill in using Claude Code's isolated task assistants. Related skills are explaining how the separate context window, inputs and summaries work, creating custom subagents, and designing reliable ones with structured output formats, obstacle reporting, and limited tool access. Claude Academy teaches all of these in its course "Introduction to subagents".